**One function behind several resource tasks**

Different components of an application built on the Model Context Protocol (MCP) have different needs: one fetches a document's contents, another lists which resources are available, and a third integrates resource data into prompts. All three can rely on the same piece of MCP client code. With an example document server, the URI `docs://documents` yields document names and `docs://documents/report.pdf` yields one document's text. The shared building block that these components call is the client's `read_resource` function.